Elena, a backend developer, wants a Python script that hands a bug to an agent, keeps an identifier for continuing later and prints what the run cost.

The Python Claude Agent SDK does this with `query()`, which yields messages as the agent loop runs. The final one is a `ResultMessage`, detected with `isinstance`:

```python
import asyncio
from claude_agent_sdk import query, ClaudeAgentOptions, ResultMessage

async def run_agent():
    session_id = None
    try:
        async for message in query(
            prompt="Find and fix the bug causing test failures in the auth module",
            options=ClaudeAgentOptions(max_turns=30),
        ):
            if isinstance(message, ResultMessage):
                session_id = message.session_id
                if message.total_cost_usd is not None:
                    print(f"Cost: ${message.total_cost_usd:.4f}")
    except Exception as error:
        print(f"Session ended with an error: {error}")

asyncio.run(run_agent())
```

Saving `message.session_id` lets Elena resume the session. In Python, `total_cost_usd` is typed as optional, which explains the `is not None` check before printing. The try block catches the error that a single-shot `query()` raises after an error result.